Claude Cowork accepts follow-up prompts that narrow a finished market sizing to one part of the market. The research can be focused on a particular vertical, a company size or a geographic sub-market, which is a way to go deeper on the most attractive market. An example by company size:

```
Drill into the mid-market segment (100-500 employees). What's the specific opportunity there and who's winning that space?
```